After fetching a Developer API key from a secrets manager, a Python application hands it to the Claude Python SDK through the `api_key` argument:

```python
client = Anthropic(api_key=key_from_your_secrets_manager)
```

If the key is already in the environment under `ANTHROPIC_API_KEY`, no argument is needed, because the client reads that variable:

```python
client = Anthropic()
```

Neither approach puts the secret itself in the program text. Don't commit the key to source control, ship it in client-side code or include it in a prompt.